**anthropics/life-sciences and users' own target files**

The GitHub repository anthropics/life-sciences hosts binder-gauntlet, a skill for designing and checking de novo miniprotein binders, along with a sample built around a public target, human PD-L1. On the matter of targets that users bring themselves, the sample README is brief: "Your own target files are never checked in to this repository." The sample's own structures and sequences are fetched by the user from the Protein Data Bank and UniProt.